The self-hosted Agent Proxy for Claude Code entered beta on December 18, 2026, the date on which Anthropic announced its availability. It is a Linux program that an organization runs inside its own network, placed between self-hosted Claude Code sessions and the services those sessions call. The announcement listed the feature for Team and Enterprise account types.